Friday's build of a ski resort's trail-report plugin gives staff garbled lift names, and the on-call developer is hunting for an undo endpoint. In the Plugins API for Claude Enterprise organizations, going back uses the same call as going forward: choosing the served version, meaning the version members receive.

```
POST /v1/organizations/plugins/{plugin_id}

{"served_version_id": "<version ID>"}
```

A new build's ID in that body promotes it, and an earlier version's ID rolls the plugin back. Version IDs carry the `pluginver_` prefix, and the request needs an Enterprise Admin API key with the `write:plugins` scope.

Each successful request also sets the plugin's pin through the API again and cancels any wait. The pin holds later uploads back from being served, and a plugin cannot be unpinned. The API is unavailable to Claude Console organizations and to organizations with HIPAA readiness enabled.